**`sshd -t` when updating an SSH server for Cowork**

`sshd -t` is the command to run before restarting an SSH server whose settings you changed, because the server won't start with settings that it doesn't support. The step comes up when you update a server for Cowork: starting January 4, 2027, shell commands in a Cowork task might not connect to servers that support only finite field Diffie-Hellman key exchange or DSA keys.

```text
sshd -t
```